**Raising or lowering effort partway through a chat**

A conversation with Claude might begin with easy exchanges and later reach a hard problem that deserves more work. The choice of method depends on the prompt cache. If preserving it matters, the Messages API option is per-message effort, provided the model supports it. If losing some or all cached content is acceptable, the developer can put a new value in the top-level `output_config.effort` field when making the following request.